"What can we actually decide centrally about how Claude Code reuses earlier context?" Kenji, who runs developer tooling at a logistics firm, has to answer that question for a planning meeting and would prefer not to depend on each engineer's shell profile.

The reuse in question is prompt caching: the API matches the start of each request against content it recently processed and fully processes only what changed. Administrators have two organization-level controls, and both go in the `env` block of Claude Code's managed settings.

- `DISABLE_PROMPT_CACHING`, set to `"1"`, turns caching off for all models. This is occasionally useful for debugging caching behavior with a specific model or provider.
- `CLAUDE_CODE_PROMPT_CACHE_TTL` keeps caching on and sets how long the main conversation's cache lasts.

Kenji can report that the first variable removes caching, while the second adjusts its lifetime.